Default Attack Surface Reduction, stage 1 of the attack-surface-analysis skill in Anthropic's Claude Security plugin, has Claude classify every candidate piece of code along four reachability axes. They are authentication, interaction, configuration gating and protocol session state depth, and each candidate is classified along all four. The stage's goal is to move complex code one step along any of these axes, and it adds that making the code unreachable entirely is better.